**What are the calls for finding a session's threads, fetching one, and archiving it? Python, Managed Agents.**

Threads are the context-isolated event streams in which the agents of a Claude Managed Agents multiagent session (beta) run. The Python SDK exposes them under `client.beta.sessions.threads`:

```python
client.beta.sessions.threads.list(session_id)
client.beta.sessions.threads.retrieve(thread_id, session_id=session_id)
client.beta.sessions.threads.archive(thread_id, session_id=session_id)
```

Over HTTP, the same three operations are:

```
GET  /v1/sessions/{sid}/threads
GET  /v1/sessions/{sid}/threads/{tid}
POST /v1/sessions/{sid}/threads/{tid}/archive
```

Note the argument order. Listing takes the session ID as its positional argument, while retrieving and archiving take the thread ID first and the session ID as the `session_id` keyword. The SDK sets the `managed-agents-2026-04-01` beta header automatically on these calls.